**Reusing one product breakdown across analytics endpoints**

*My helper sends `group_by[]=product` to the skills endpoint and handles five values. I assume I can point it at Claude's other organization analytics endpoints unchanged?*

Not safely, because the `product` dimension differs by endpoint. Get Skill Usage (`GET /v1/organizations/analytics/skills`, Claude Enterprise, `read:analytics` scope) can return `chat`, `claude_code`, `cowork`, `office_agent` and `chat_cowork_unified`.

On `/plugins` only `cowork`, `claude_code` and `chat_cowork_unified` occur, as these are the only surfaces with plugin attribution. On `/artifacts` you will see only `chat`, `claude_code`, `cowork` and `chat_cowork_unified`, the surfaces that create artifacts. The `/apps/chat/projects` endpoint does not support the product dimension at all and rejects a `product` entry in either `group_by[]` or `filter[]`.